A developer building a recipe-planning assistant on Claude Opus 5.6 adds today's pantry contents to the system prompt before every turn. The first reply works, but the second request fails with a 400 from the Claude API:

```
messages.N.content.M: Invalid `signature` in `thinking` block. The block is bound to a different conversation. Remove the block, or set `thinking.block_binding.prefix_mismatch_behavior` to "drop_block".
```

This is the preserved thinking check, also called the history-editing check. The message means that the system prompt, the tool list, or an earlier message changed after the named thinking block was produced. Here the rewritten system prompt is the cause. `N` is the position of the message and `M` the position of the content block inside it. The developer should compare those three parts of the request with what was sent when the block was generated, and then stop the app from altering them between turns.